The `description` of an Agent Skill carries the entire burden of triggering, meaning the agent's decision to load and use the skill. The reason lies in how agents start up: they see only the `name` and `description` of each skill, and the rest of `SKILL.md` is read after a task matches. If the description doesn't convey when the skill is useful, the agent won't know to reach for it.